The `authorization: Bearer` header can carry any of the three credentials that Claude Platform's Admin API accepts for managing an organization. An access token with the `org:admin` scope is sent in it. A Console Admin API key, which starts with `sk-ant-admin...`, can be sent in it as well, and so can a personal key or service account key scoped to the organization. The other header, `x-api-key`, is an alternative for those key credentials.